Whiteboard-specific MCP workflows get their own server in the Zoom Plugin for Claude, separate from the servers for meetings and for Zoom Docs. The address to look for is `https://mcp-us.zoom.us/mcp/whiteboard/streamable`. In the table of included MCP servers in the plugin's CONNECTORS.md, that endpoint belongs to the connector called `zoom-whiteboard-mcp`.